**Q: We export our proxy variables in `/etc/profile.d` on a Linux server. Over SSH from Claude Desktop on 3P, the first message fails and the second works. Why?**

That is the expected behavior. In Claude Desktop on third-party (3P) 20.3155.0 or later, an SSH remote session, where Claude Code runs on the host, uses the proxy and certificate variables from the SSH user's login shell only after a first failure. One message fails because Claude Code can't connect, the user sends another, and Claude Code then starts with those variables.

Claude Desktop doesn't use them at all if Claude Code managed settings, on the device or the host, set a proxy or certificate variable. To avoid the failed message, set the proxy in Claude Code's settings on the host.